**Q: I'm fairly new to all this. Is there something I can add to Claude so that it can work with my AWS resources?**

Yes. The Claude marketplace on claude.com lists a plugin called the AWS API MCP Server, and its page has an "Add to Claude" button for adding it. The server lets AI assistants manage AWS resources, and it does so by using AWS CLI commands, the commands of the AWS command-line interface. To find it, look for the name AWS API MCP Server in the plugins part of the marketplace, at claude.com/marketplace/plugins/aws-api-mcp-server.